**Our API billing is on prepaid now, and nobody remembers what we had before. Is the old billing type recorded anywhere?**

The Claude Compliance API activity feed has an event for that change. `platform_billing_upgraded_to_prepaid` records that the organization's API billing was upgraded to the prepaid plan, and its `previous_billing_type` string gives the billing type that applied before the upgrade, for example "api_evaluation". Request it by type:

```
GET /v1/compliance/activities?activity_types[]=platform_billing_upgraded_to_prepaid
```

The activity also has an `actor` and an optional `created_at`. A page of results can hold fewer than `limit` activities while `has_more` is `true`, so keep paging until `has_more` is `false` before concluding that the event isn't there.